Frameworks for evaluation-driven design in the agentic era form part of what Yuki Kitamura, General Manager, shares about NRI's evaluation-first approach. Kitamura presents this at Code w/ Claude 2026, in the session titled "How NRI picks models with business-task benchmarks: A continuous eval loop for enterprise adoption."